**Questions from a help desk about failed downloads in Claude Desktop on 3P**

*A user of Claude Desktop on third-party (3P) saw a message in the claude.ai import wizard, but sessions in the Claude tab still work. Is something wrong?*

Possibly. If the download of the Claude CLI binary (the agent helper) fails while an earlier version is on the device, those sessions carry on with the earlier version. The import wizard message can be the first visible sign.

*Should we delete the old binary to get a clean start?*

No. Conversations and tasks need that version until the download succeeds.

*Another device also has an old binary, yet nothing starts. Why?*

Compare the versions. In Claude Desktop 19.28495.1 or later, the fallback works only when the earlier binary is Claude Code 2.1.308 or later. A device receives such a binary from a successful download in Claude Desktop 3.1623.4 or later. With only an older binary, conversations and tasks fail to start as they would with none.

*What does "Checksum mismatch" under **Failed to start Claude's workspace** mean?*

It concerns the other downloaded component, the VM workspace bundle. That headline and **Couldn't download Claude's workspace** both appear when the download fails or the file doesn't pass verification. The text underneath is the download error. Other examples begin "Download failed", "Request error", "Claude's workspace download was not the expected file", or "Claude's workspace download could not be unpacked on this computer".

*Our Linux machines use the offline package. Why would they show download messages?*

On a Linux device with the offline package, the workspace and Claude CLI failure messages can indicate a damaged file in the package.